**Question: With server-side fallback on the Claude API, I assume I can list any Claude model I like as the backup. Correct?**

Not quite: you can name only permitted models. That restriction is one of the feature's two trade-offs, and the other is that server-side fallback is in beta.

In return, the retry happens on the API's side. When the first model returns a refusal (a declined request), the Claude API tries another model inside the same request, so your code doesn't send a second one. Choose it when that single-request behavior is what you want. If you need custom logic instead, write your own retry. If you use the SDK and prefer one setting on the client, client-side fallback fits, though it is also in beta.